# Glossary: EFS status terms for platforms

These entries cover the names that a platform meets when it offers Enterprise Frontier Safeguards (EFS) to its own customers on Claude Platform.

**`programs.efs`.** The object on a customer's user profile that records their EFS status. The API reference calls it `user_profile_efs_program`, under `user_profiles`. It contains `status` and `features`.

**`programs.efs.status`.** The overall state, with three possible values: `pending`, `active`, and `rejected`.

**`programs.efs.features`.** A description of what the approval covers. Every feature inside it has a `status` of its own, limited to `active` or `inactive`.

**`cmek`.** The feature that lets the customer's traffic use an encryption key, whether the platform or the customer holds it.

**`data_retention_exemption`.** The feature that opens models that normally require data retention to the customer's traffic.

**`human_review_exemption`.** The feature that permits the traffic to use a workspace where Anthropic Human Review is turned off.

**`storage`.** The feature that allows a bucket held by either the platform or the customer.

**`user_profile.program_status_updated`.** The webhook event that accompanies the field. It tells the platform that a customer's EFS status might have changed, while the actual value stays in `programs.efs`.

**`programs.edc`.** A similarly named field that reports Enterprise Data Controls. Platforms can't offer Enterprise Data Controls to their customers, so this field plays no part in tracking a customer's EFS status.

An approved profile puts the terms together like this:

```json
{
  "status": "active",
  "features": {
    "data_retention_exemption": { "status": "active" },
    "cmek": { "status": "active" },
    "storage": { "status": "active" },
    "human_review_exemption": { "status": "active" }
  }
}
```